A custom lookup tool has found three product manual passages and needs to return them to an agent in Claude's Managed Agents as search results. Each passage becomes a `search_result` block, and all three must include `citations`, written as `"citations": { "enabled": true }`. Managed Agents accepts such blocks only in tool results, and a `user.custom_tool_result` event is one example. The `agent.message` events that follow still carry no citations.